A ski resort's Java chatbot must look up lift status whenever a guest asks, so its requests oblige the model to call a function. When the team points it at Claude Sonnet 5.6, the chat call fails, and so does the preflight call that measures prompt size:

```text
tool_choice: type "tool" and "any" are not supported for this model.
```

This 400 error comes from forced tool use, meaning a `tool_choice` of type `any` or `tool`. Claude Sonnet 5.6 refuses both types on the Messages API and on the token counting endpoint. The field is `toolChoice` in Java and PHP, and `ToolChoice` in C# and Go.

Code from Claude Sonnet 5, Sonnet 4.6, Sonnet 4.5, Sonnet 4, Haiku 5.5 and Haiku 4.5 is affected. The replacement is type `auto` with a prompt that says when to use the tool, and code that copes when no call comes.